Two public keys sit in a config file at a florist delivery network, and a signed log statement from Anthropic arrives with nothing labeled "key ID". The developer can't see which key goes with which signature.

The selector is inside the signature line. For checkpoints of the Access Transparency transparency log (beta, Compliance API), base64-decode the value at the end of the line. The first 4 bytes are the signing key's `key_hash`, and the remaining bytes are the signature. In Python:

```python
import base64
decoded = base64.b64decode(value)
key_hash, signature = decoded[:4].hex(), decoded[4:]
```

The result is 8 lowercase hex digits, the format of `key_hash` in the `log_keys` entries from `GET /v1/compliance/transparency_log/keys`. Verify with the matching entry. Ignore a signature line if its name is not your origin (`axt.anthropic.com/<organization UUID>`) or if you do not hold its key hash.